**Adding a federation issuer and seeing which ones exist**

When an administrator wants to add a federation issuer through the Claude API, or to see the issuers already there, the same URL handles both jobs. Authentication is also shared: each request needs an `org:admin`-scoped OAuth access token, which can come from `ant auth login --scope org:admin` or a workload identity federation rule. Adding an issuer uses the Create Federation Issuer call:

```
POST /v1/organizations/federation_issuers
```

Viewing the issuers uses the List Federation Issuers call:

```
GET /v1/organizations/federation_issuers
```